About the Role is the third part of a job post in the Job Post Structure Guide, a reference file used by the job-post-builder skill in Anthropic's Small Business plugin. It is a single paragraph describing what success in the role looks like 12 months in: what the person will have built, shipped or changed. The guide says this paragraph grounds the responsibilities that come after it.